Claude Code plugin skills need no packaging step. The skill-development skill in Anthropic's plugin-dev plugin, found in the anthropics/claude-plugins-official repository, explains that such skills are distributed as part of the plugin itself and not as separate ZIP files. Users get a plugin's skills when they install that plugin.